Box Agent uses the Claude Platform's Skills API for specialized document creation, according to a customer testimonial published by Anthropic, which called the API "a straightforward way" to build it. In the testimonial's example of a bank, a skill captures the firm's credit methodology and approved memo format. Box Agent applies that skill to financial statements and deal documents already in Box and produces a source-grounded credit memo for analyst review. The testimonial adds: "Banks get agents for complex workflows without building each one from scratch."